**Q: I saw a quote somewhere about weeks of developer learning shrinking to a couple of days. Who said it, and what were the exact words?**

The speaker is Guy Gur-Ari, Chief Scientist at Augment Code, a company that uses Claude on Google Cloud's Vertex AI. His words were: "Tasks that would take weeks for a developer to learn can now be completed in a day or two." Anthropic quotes him in its article "What are the key benefits of transitioning to agentic coding for software development?", in its discussion of faster development timelines. The quote follows Augment Code's report of an enterprise customer completing in two weeks a project that the customer's CTO had estimated at four to eight months.